**Claude Opus 5, Fable 5, and Mythos 5 as destinations**

Claude Opus 5 reads thinking blocks from itself and from Claude Opus 4.8, Sonnet 5, Haiku 4.5, and earlier Opus, Sonnet, and Haiku models, and from no others. Claude Fable 5 and Claude Mythos 5 have a longer list: each other, Claude Mythos Preview, Claude Opus 5, and that same earlier group. A block from any model outside the list is dropped for the request, with no error.